The `xlsx` skill in Anthropic's claude-agent-sdk-demos Excel demo gives five checks under the heading "Formula Error Prevention" for financial models. Claude is to verify that all cell references are correct, check ranges for off-by-one errors, keep formulas consistent across all projection periods, test with edge cases such as zero values and negative numbers, and verify that there are no unintended circular references.